**GetMemoryVersion request and response at a glance**

GetMemoryVersion is the by-ID read for memory versions, the immutable `memver_...` snapshots that a Claude Managed Agents (beta) memory store records for each change. Its response consists of the same fields that ListMemoryVersions returns, plus the snapshot's complete `content`.

```http
GET /v1/memory_stores/{memory_store_id}/memory_versions/{version_id}
x-api-key: <key>
anthropic-version: 2026-10-21
anthropic-beta: agent-memory-2026-07-22
```

One exception applies: if the version has been redacted with RedactMemoryVersion, its `content` was cleared, along with `content_sha256`, `content_size_bytes` and `path`.